A freelance developer sells a receipt-scanning add-on and has promised customers sample code in whichever language they use. The TypeScript sample works, and the plan is to translate its method call word for word into the other languages.

A literal translation won't match, because each Claude SDK has its own way to send a structured outputs request, in which a type from the language describes the JSON that Claude should return.

| Language | Method | How the type is supplied |
|---|---|---|
| TypeScript | `client.messages.parse()` | `output_config: { format: zodOutputFormat(schema) }` |
| C# | `client.Messages.Create<T>()` | the generic type argument |
| Java | `client.messages().create(params)` | `.outputConfig(Receipt.class)` on the builder |
| PHP | `$client->messages->create()` | `outputConfig: ['format' => Receipt::class]` |
| Go | `client.Beta.Messages.New` | a struct pointer as `Schema` |

The Go sample deserves a comment, since passing a struct as the schema is in beta there. Go customers who want the stable `client.Messages.New` pass a raw JSON schema instead.